**I want a Managed Agents agent to hand tasks to other agents and get input from a second model. Where does that live in the Terraform resource?**

It lives in the agent's `multiagent` argument, one level deeper than you might guess. In the Anthropic Terraform provider, that argument takes an object with exactly one key, a dated type name:

```hcl
multiagent = { multiagent_20261001 = { ... } }
```

The `multiagent_20261001` type lets an agent hand work to subagents, start workflow runs and consult an advisor model. Its settings are `subagents`, `workflows` and `advisor`, and they go inside the `multiagent_20261001` object, not directly under `multiagent`. For your case, look at `subagents` and `advisor`. The `anthropic_beta_agent` resource calls a beta API.